Which Claude account can you use to try out sign-up from your connector? Pick one whose email address the test server has no account for. With your changes deployed to that server, open a browser that has no logged-in session with your product. Signing in with Claude is in beta on Claude Platform, and the account must meet one more condition: it has to be on the test app's **Test users** list.